The test suite for a bus-timetable Q&A bot uses `pytest-httpx` to stub Claude's answers. Its developer already knows that the Anthropic Python SDK sends requests with `httpx2` and that `httpx2.alias_httpx()` makes `import httpx` resolve to `httpx2`. He put that call at the top of `conftest.py`, and the stubs still aren't hit.

Load order explains the failure. The alias has to be set before anything imports `httpx`, and the pytest plugins of both `pytest-httpx` and `respx` import `httpx` first, so a call in `conftest.py` comes too late.

The call belongs in a module of his own, here named `early_alias.py`:

```python
import httpx2

httpx2.alias_httpx()
```

He then has pytest load that module first by using the `python -m pytest -p <module>` form:

```bash
python -m pytest -p early_alias
```